**Where can Claude Opus 4.1 and Claude Opus 4 still be used, and what are they listed at for batch work?**

Both models are retired, each with its own exceptions. Claude Opus 4.1 is retired except on Claude Models on Google Cloud (Google managed) and Bedrock. Claude Opus 4 has a narrower exception: it is retired except on Claude Models on Google Cloud (Google managed), with no Bedrock carve-out.

Their listed Message Batches API prices are identical, at $7.50 / MTok for batch input and $37.50 / MTok for batch output, MTok being a million tokens. For comparison, Claude Opus 4.5 through Opus 4.8 and Claude Opus 5 are listed at $2.50 / MTok input and $12.50 / MTok output, a third of the retired models' rates.